By default, the Anthropic Terraform provider's next apply reverts a Claude Tag setting such as `instructions` that was changed outside Terraform. You can exempt a setting so that those changes stay, with one limit: the exemption does nothing on the first apply, which clears an omitted setting regardless. For Claude Tag (beta API, Claude Enterprise organizations only), the exemption goes in the resource's `lifecycle` block as `ignore_changes`:

```hcl
ignore_changes = [settings.instructions]
```